**Test plan: does Claude save its notes before tool results are cleared?**

*Scope.* This plan covers a Python agent on Claude Opus 5.6 (`claude-opus-5-6`) that updates many source files in a run too long for the context window. It uses tool result clearing, a beta context editing strategy that removes old tool results on the server, and the memory tool, which lets Claude write memory files and read them later.

*Configuration under test.* Both features must appear in one request, along with the beta name. The edit needs nothing beyond its type.

```python
client = anthropic.Anthropic()

response = client.beta.messages.create(
    model="claude-opus-5-6",
    max_tokens=4096,
    messages=[{"role": "user", "content": "Rename the logger in every module."}],
    tools=[{"type": "memory_20250818", "name": "memory"}],
    betas=["context-management-2025-06-27"],
    context_management={"edits": [{"type": "clear_tool_uses_20250919"}]},
)
```

*Why a test is needed.* Two prompts normally push Claude to save: the memory tool's instruction to record progress while working, and an API warning sent when the context approaches the clearing threshold. Claude Opus 5.6 and Claude Sonnet 5.6 receive no such warning from the API, so only the first prompt applies here.

*Steps.*

1. Add the agent's file tools to `tools` and run a task long enough to trigger clearing.
2. Open the memory files and look for a summary of the changes completed so far.
3. Ask about a detail from an early, already cleared result, and see whether Claude finds it in memory.

*If step 3 fails.* Name the tool that produced the lost detail in the `exclude_tools` option of the clearing strategy. Clearing then skips that tool's results permanently. The cost is that those results go on occupying context, so repeat the run and watch the token count.